"A quote built on an open question prices a guess, and once it exists it gets sent." That is the reason given in the Claude for Manufacturing plugin for keeping price, lead time and terms out of the pass that drafts the questions they depend on, even if the user said "take this all the way to a quote." Quoting with the open questions as exclusions stays possible, but it is never the default: the estimator chooses it at Gate 2, the bid/no-bid approval, once the questions have been seen. The instruction belongs to the `rfq-to-quote` skill.